Picture a firm with more contracts than its staff can read affordably. It also wants dates and parties pulled out without manual effort, short summaries in one uniform format, exact citations behind each legal point, and faster research. Every need in that picture points toward a large language model. Volume, automated metadata extraction, standardized summaries, precise citations, and expedited research are the five indicators for deciding to use Claude for legal summarization.